**Where did "Default teammate model" go? I can't find it in `/config`.**

It was taken out. Claude Code 2.1.234 removed the "Default teammate model" setting from `/config`. Since that release, the rule for agent teams works like this: a teammate runs on the same model as the team's leader, unless the spawn that creates the teammate names a model. So if you want a teammate on something other than the leader's model, the model has to be named when that teammate is spawned, because `/config` no longer holds a default for it.